`client.messages.parse()` is a method in the Python and TypeScript SDKs that is used with structured outputs. With Claude Opus 5.6, the call can raise a JSON error, so the calling code should catch parse errors. This is one of the updates for code that migrates from Claude Opus 5.5, earlier Opus models back to Claude Opus 4.1, Claude Sonnet 5.5, or Claude Sonnet 5.